Copying a job template went wrong at a language-learning startup. The task was updated to "write a beginner Spanish lesson entirely in Spanish," but the checklist still demanded that every explanation be in English. The job stopped, and an automatic retry resent the same inputs.

In Claude Managed Agents (beta), an outcome pairs a `description` with a `rubric` in a `user.define_outcome` event, and a separate grader scores the work. A `span.outcome_evaluation_end` event with `result: "failed"` means the rubric fundamentally doesn't match the task, for example when the description and rubric contradict each other. The session then goes `idle`.

This differs from `needs_revision`, where the agent simply iterates again. The mismatch is in the definition, so resending it leaves the contradiction in place. The developer should read the event's `explanation`, make the description and rubric agree, and send a corrected `user.define_outcome`, which is allowed once the previous outcome is terminal.